**I've managed translations for years, and my worry is always that the copy stops sounding like us. Does the localization skill in Brand Tone Skills - Automations.app claim to deal with that?**

It does. The Claude marketplace listing for Brand Tone Skills - Automations.app says the brand-voice-localization skill adapts supplied brand copy for another language or market while preserving four things: the brand voice, the factual meaning, the terminology and cultural suitability. The target it names can be either a different language or a different market. Translation review and localization are among the uses that the listing gives for brand-voice-localization, which is one of the plugin's 12 independent AI agent skills.